# Who decides what: tool and person in the code-modernization plugin

Version 1.0.0 of the code-modernization plugin for Claude Code, published in the `anthropics/claude-plugins-official` repository, splits its decisions between automation and people. Its changelog puts the human side under the heading "People decide what only they can."

| Decision | Made by | How it works |
|---|---|---|
| Which rules are extracted from the code | The plugin | Extraction is proportional. A rule that turns up in several files is folded into a single rule, and the rule count follows the size of the code. |
| Verdict on a flagged rule | A person | `modernize-review` records the verdict for each flagged rule. |
| Verdict on a module | A script | `modernize-verify` reports PROVEN, PARTLY PROVEN or NOT PROVEN, computed from files the script parses itself. |
| Accepting a difference found by the proof | A person | Acceptance is given once per input, and the tool never gives it. |

Two different things are called a verdict here, and they are easy to confuse. A rule verdict is a human judgment about one flagged rule. Once `modernize-review` has recorded it, three later parts of the work read it: the plan, the build and the tests. A module verdict is a computed result of the proof, the plugin's check that new code behaves like the old, and each module gets only one.

The last row of the table is where the two sides meet. The proof discovers a difference, but only a person can accept it.